Most of what a firmware-refactoring agent reads during a session is the same code it saw earlier. Its developer wants a number for how much reusing that context saves in a 1-hour Claude Managed Agents session on Claude Opus 5.6 with 50,000 input and 15,000 output tokens.

Without prompt caching the session costs $0.58 USD. With caching active and 40,000 of the input tokens billed as cache reads, the total is $0.428 USD:

* Uncached input: 10,000 × $4 / 1,000,000 = $0.04
* Cache reads: 40,000 × $4 × 0.05 / 1,000,000 = $0.008
* Output: 15,000 × $20 / 1,000,000 = $0.30
* Session runtime: 1.0 hour × $0.08 = $0.08

The 0.05x multiplier is Claude Opus 5.6's rate, and it should not be reused for every model. Claude Opus 5, for example, charges $0.50 per million cache read tokens against $5 for base input. On Amazon Bedrock, AWS bills sessions instead.